**How to receive Zoom webhooks in Express, following the Zoom plugin's skeleton**

The partner-built Zoom plugin for Claude offers a webhook ingress skeleton in its meeting, webhook and OAuth orchestration guide. These steps reproduce it.

**1. Set up the subscription outside the code.** The receiver belongs in your app code, but the Zoom event subscription is configured at the Marketplace app level. The guide says not to treat subscription enablement as a per-request runtime API step unless Zoom exposes a product-specific admin API for that exact surface.

**2. Answer URL validation first.** In `handleWebhook`, this branch comes ahead of any signature check. It hashes `plainToken` with HMAC-SHA256 using the webhook secret and returns both values as JSON:

```ts
if (req.body?.event === 'endpoint.url_validation') {
  const plainToken = req.body.payload?.plainToken;
  const encryptedToken = crypto.createHmac('sha256', secret).update(plainToken).digest('hex');
  return res.json({ plainToken, encryptedToken });
}
```

**3. Write the signature check.** It reads two headers, builds a `v0:` message from the timestamp and body, and compares the prefixed hex digest to the signature header. The body is `req.rawBody`, with `JSON.stringify(req.body)` as the fallback.

```ts
export function verifyZoomSignature(req: Request, secret: string): boolean {
  const ts = String(req.headers['x-zm-request-timestamp'] || '');
  const sig = String(req.headers['x-zm-signature'] || '');
  const rawBody = (req as any).rawBody || JSON.stringify(req.body);
  const msg = `v0:${ts}:${rawBody}`;
  const expected = `v0=${crypto.createHmac('sha256', secret).update(msg).digest('hex')}`;
  return sig === expected;
}
```

**4. Reject or enqueue.** Every other event must pass that check. A failure gets HTTP 401 and `invalid_signature`. A pass is written to a durable queue before the 200 reply goes out:

```ts
if (!verifyZoomSignature(req, secret)) {
  return res.status(401).send('invalid_signature');
}

await enqueue(req.body); // durable queue write
return res.status(200).send('ok');
```